`claude-haiku-5-5` is the model used in the Claude Cookbook session browser tutorial for the Python Claude Agent SDK, published March 30, 2026. It was chosen because the demo sessions are short and meant to be cheap and fast.

```python
MODEL = "claude-haiku-5-5"
```

That choice is specific to the demo. A real product should pick whichever model fits its agent.